An archived channel, a channel outside the named workspace, a channel hidden from Claude's Slack app, and a workspace without that app all lead to the same result during channel setup: a `404`. Each of these can be checked in Slack. Where ownership of the workspace runs through an Enterprise Grid, the app has to be installed on the Grid itself. These checks belong to the Set Up Slack Channel request in the Claude Tag API, a beta for Claude Enterprise organizations.